A freelance bookkeeper works for several clients and signs in to more than one company's sales system. Before she asks for a bakery's open deals, she worries that the numbers might come from the account of a different client.

Anthropic's Small Business plugin addresses this in its shared file `crm-of-record.md`, which tells skills to verify the organization before any CRM record contributes to an answer. For Zoho CRM the check is a call to `getOrganization`, which returns the company name on the connected account.

The skill compares that name with the business it is working for. If the two don't match, the instruction is to stop and say so rather than report another company's pipeline. In the bookkeeper's case, a Zoho connection pointing at some other client would produce a plain statement of the mismatch instead of a deal list presented as the bakery's.